**`model_fallbacks` in JSON output**

`model_fallbacks` joined the output of `claude -p --output-format json` in Claude Code 2.1.359 (January 5, 2027). It reported cases where the main conversation switched models after an error or a flagged message, and it gave both models along with the reason for the switch.

```
claude -p --output-format json
```